A coding bootcamp instructor is asked by students whether an AI assistant actually helps a beginner who has been handed a product they have never seen. He wants a measured result to show them.

Palo Alto Networks ran a pilot program that speaks to this, as reported in its Claude Platform case study. In the pilot, junior developers with no prior knowledge of a complex product completed integration tasks 70% faster with Claude's assistance. The conditions matter when the instructor repeats it: the participants were junior, the product was complex and unfamiliar to them, the work was integration tasks, and the result came from a pilot. The cybersecurity company uses Claude on Google Cloud, and the case study names Claude 3.5 Haiku and Claude 3.5 Sonnet as the models it employed for development work at the time.